Why can the office manager at a chimney-sweeping firm edit the scheduling agent's saved notes through Terraform, yet not even look at its packaged instructions? She holds the user role and signs in as herself.

Claude Managed Agents resources have different role requirements in the Anthropic Terraform provider on the Claude API. A login needs no developer role for memory stores and memories (`anthropic_beta_memory_store` and `anthropic_beta_memory`), so her notes apply. Skills (`anthropic_skill`) are stricter. A login needs at least a developer role for them, even to read them, whereas a lower role can still read agents, deployments, vaults, vault credentials and environments.

Switching to a personal key scoped to the workspace won't get around this. Such a key is limited by its owner's role too, including on skills and on reading environments. She needs a developer role, or a teammate who has one.